**Having Claude call its tools through JavaScript**

A Claude Code user who wants Claude to reach its tools by writing JavaScript can opt in to an experimental feature that arrived in release 2.1.323. An organization that does not want the feature can turn it off. One documentation page, https://code.claude.com/docs/en/code-mode, explains both steps. The feature's name is Code Mode.